A developer linking a data-warehouse MCP server to Claude is filling in environment variables for the bootstrap container. She has an Admin API key ready and is looking for the place to paste it.

MCP tunnels endpoints on Claude Platform (research preview) do not accept Admin API keys. The `setup init` command authenticates through Workload Identity Federation (WIF), which supplies an access token with the `workspace:manage_tunnels` scope. It reads these variables:

- `ANTHROPIC_FEDERATION_RULE_ID`
- `ANTHROPIC_ORGANIZATION_ID`
- `ANTHROPIC_WORKSPACE_ID`, which is optional
- exactly one of `ANTHROPIC_IDENTITY_TOKEN_FILE` or `ANTHROPIC_IDENTITY_TOKEN`

She sets the rule ID and organization ID, adds the workspace ID if she wants it, and picks a single identity token variable. If she chooses `ANTHROPIC_IDENTITY_TOKEN_FILE`, she leaves `ANTHROPIC_IDENTITY_TOKEN` unset in the setup container.